**Show full prompt** and **Open in** appear under **Fix with Claude Code** when an administrator is fixing a risk detection finding in Claude Managed Agents. **Show full prompt** displays the prompt so it can be read, and **Open in** sends that prompt to Claude Code. An administrator who would rather edit the agent by hand clicks **Open agent** instead.